A two-person team making quilting pattern software signs internal certificates with its own authority, including the one on its Model Context Protocol (MCP) tool host. Self-hosted Claude Managed Agents runs under Docker Compose, and `.env` has no `SSL_CERT_FILE`.

The fix is to mount the authority's certificate in the server's container:

1. Place `ca.pem` beside `docker-compose.yml` and run `chmod go+r ca.pem`.
2. Uncomment the mount to `/etc/cma-server/ca.pem` in `docker-compose.yml`, also adding it to the `cma-server` service's own `volumes:` list if there is one.
3. Set `SSL_CERT_FILE=/etc/cma-server/ca.pem` in `.env`.
4. Recreate the service from a terminal with no `ANTHROPIC_`, `CMA_`, `SSL_CERT_`, or proxy variables set, using the same `COMPOSE_FILE` value or `-f` options that started the stack:

```bash
docker compose up -d --force-recreate cma-server
```

Afterward, allow the host and apply that change. If `SSL_CERT_FILE` were already set, the certificate would go into the file it names.